A hackathon team built a trivia-host agent over a weekend and now wants to tear it down. They run `terraform destroy`, and it stops with an error.

The cause is deletion protection, which is on by default in the Anthropic Terraform provider (beta). `terraform destroy` keeps stopping with an error until the protection is turned off. For a configuration with an `anthropic_beta_environment` and an `anthropic_beta_agent`, add this line inside both resource blocks:

```hcl
deletion_protection = false
```

Next, run two commands in this order:

```bash
terraform apply
terraform destroy
```

The apply comes first, and the destroy follows it. Once it runs, `terraform destroy` deletes the environment, which is where the agent's tools run, and archives the agent. The trivia team should check that the line appears in the environment block as well as the agent block before applying.